# Decision guide: adding the Agent Proxy to a new or an existing environment

The plan for rolling out Claude Code's self-hosted Agent Proxy, a public beta feature that carries your self-hosted runners' traffic to allowed hosts and the Anthropic API, depends on whether the environment already has runners.

**Is the self-hosted environment new?** Bring up the proxy first and start the runners after it.

**Does it already have running runners?** Budget for two replacements:

| Replacement | When |
| :- | :- |
| First | Before the environment's first Agent Proxy key is issued |
| Second | When runners switch to the egress rule that limits their outbound traffic |

Both replacements interrupt the runners' sessions, and an interrupted session can lose unpushed work.

These two points line up with the setup order:

1. Update all of the environment's runners. The first key comes only after this.
2. Set up the proxy on its own VM.
3. Point the runners at the proxy and replace them under the runner egress rule.
4. Check that the runners use it.

**Who has to be available?** Someone with permission to manage the whole organization, because that permission is required to issue the key at **Organization settings > Cloud environments** (claude.ai/admin-settings/cloud-environments).

**Can the proxy share a runner's machine?** No. For a VM install, it needs a Linux VM apart from the runners, on either an x86-64 or a 64-bit Arm CPU. Kubernetes deployments follow separate pod steps.

**What should be settled before starting?** Choose the proxy's address and port, and collect the runners' address range, the network you connect from, and the full list of hosts, ports, and private certificate authorities that sessions call.